**I'm a bit nervous about bulk tools. If I point Bulk Photo & Video Upload for Etsy at my folder, does it just start pushing files onto listings before I've seen where they're going?**

No, the seller's review comes before the upload. The Claude marketplace listing for Bulk Photo & Video Upload for Etsy describes three steps in a fixed order. First, Claude matches each file to the right Etsy listing. Second, the seller checks that match. Third, the files are added.

In the listing's own words: "Claude matches each file to the right listing, you check the match, then the files are added." The pairing of files and listings is therefore something you look over while nothing has yet been added.